**Q: What exactly does the contact query look like in Common Room's account-research skill? I want the filter, sort and fields.**

It is a second `commonroom_list_objects` call, made on Contact after the Organization fetch:

- **Filter:** `companyWebsite` `eq` the account's domain.
- **Sort:** a contact lead score (`ls_*`), descending, where the workspace has one. Otherwise the sort is `latest_activity`.
- **Limit:** 5–10.
- **Properties:** `title`, `leadScores`, `jobChangeDate`, `previousCompany` and `recentActivities`.

One caution applies to the sort. The skill, part of the Common Room plugin for Claude, tells Claude to check the LeadScore list when choosing the `ls_*` score, because organization scores also appear there and the query needs a contact score.